**`CLAUDE_CONFIG_DIR` and `~/.claude` instructions (breaking change)**

`CLAUDE_CONFIG_DIR` took on new behavior in Claude Code 2.1.347 (December 14, 2026): when it is set, the instructions in `~/.claude` stop loading. The release marked this as a breaking change. Keeping those instructions takes two steps. Link the `rules` entry of the directory that `CLAUDE_CONFIG_DIR` names to `~/.claude/rules`, and add this line to that directory's `CLAUDE.md`:

```
@~/.claude/CLAUDE.md
```